To know exactly what one piece of mid-turn advice cost in Claude Managed Agents, a developer needs the stronger model's tokens kept apart from the working model's. The platform, used under the `managed-agents-2026-04-01` beta header, provides that separation by starting a new thread for each consultation and recording usage on it. While the thread that asked for help stays `running`, the new one appears, hands over its guidance and ends itself. This brief, single-use thread is the advisor thread.